Elena cares for her grandchildren while their mother is deployed, and money is tight. A neighbor suggests a Claude tool for finding kids' programs. Elena has three worries: that it will cost something, that she will need yet another account, and that using it might count as filing something official with the government.

The tool, a connector called Military and Veteran Family Assistant, gives Claude a reviewed list of programs for military and veteran families. It is free and needs no sign-in, which settles her first two worries. As for the third, it only looks things up, and it is not the VA or the military. Asking it about kids' programs gets Elena information on where to start and how to reach each program. Contacting a program remains a step she takes herself.